Every Friday, a container port's IT group exports Claude's Slack configurations to a spreadsheet. The one used for incident duty shows up in full but rejects edits, while the one that the crane maintenance channel customized never appears.

Both results are expected from the Claude Tag API (beta, Claude Enterprise only). The first is the on-call Bundle, which claude.ai attaches as part of an on-call setup. The API lists and reads it, but changing its contents (instructions, repositories, plugins, credentials, or domain entries) returns `400` with `bundle_on_call`.

The second is a channel's own Bundle, which Claude Tag creates for a channel and manages for itself. The API doesn't list such Bundles, and requests for them return `404`. People change a channel's own Bundle in claude.ai.

The export can keep the on-call Bundle as a read-only row and carry a note that Bundles managed by Claude Tag are absent.